**How a Claude Code mod hook reaches the mods API**

To register a tool, add a command or make a network request, a hook in a Claude Code mod needs a handle on the mods API. Claude Code hands it over as the hook's first parameter, whichever event triggered the hook, and that parameter is written `$`. Related methods share a namespace: `$.tool` has `register` for tools, `$.command` has `register` for commands, and `$.http` has `fetch`, with `$.ui` and `$.fs` as further examples. In JavaScript, for a tool from the plugin `my-mod`:

```javascript
on('tool.call', { tool: 'mcp__my-mod__ticket' }, async ($, e) => {
  const response = await $.http.fetch('https://tickets.example.com/api/' + encodeURIComponent(e.id))
  return { result: response.ok ? response.text : 'Lookup failed with status ' + response.status }
})
```